`/user/bootstrap` is the Claude apps gateway endpoint from which Claude Desktop fetches its configuration. It requires Claude Code v2.1.203 or later on the gateway server, and it is opt-in: the endpoint returns 404 unless the policy matching the user carries a `desktop` key. An empty `desktop: {}` is enough to opt a policy in. Placing the key on the `match: {}` base layer in `gateway.yaml` opts in every policy that inherits from it:

```yaml
managed:
  policies:
    - match: {}
      desktop: {}
```